Lucid, Miro, and Vani by Zoho are the three tools that Anthropic names as places where a user can take a finished brainstorming board and keep working. A user who wants a written or presentation result can instead have Claude convert the board into a doc or a deck. Both options apply to boards made in Claude Whiteboards, the shared board for teams and Claude that entered beta on November 10, 2026.